Oracle AI Data Platform Workbench Databricks Migrator is a plugin made by Oracle and listed in the Claude plugin marketplace on claude.com. Its job is to let a user drive the Oracle AI Data Platform (AIDP) Databricks Migration Toolkit in natural language. The toolkit concerns moving work from Databricks to AIDP, and the plugin gives users a way to direct that toolkit through plain-language requests.